Every NDA review in the commercial-legal plugin can end with a standing instruction that tells the person what to do next with the result. One team might have the triage forwarded to a contracts manager. Another might want it submitted to the NDA workflow of its contract lifecycle management (CLM) system, or emailed together with the NDA to a team inbox. The instruction comes from the user's answer to the "NDA triage closing action" question in the cold-start interview, a skill in Anthropic's claude-for-legal repository.